**Reviewing a change request that turns on Enterprise Frontier Safeguards account-wide. We serve Claude to customers as an EFS platform on Amazon Bedrock. What should I object to?**

Raise two problems. The first is breakage: with Enterprise Frontier Safeguards (EFS) on for the whole AWS account or AWS Organization, requests that don't name a linked project can fail with a 400 error. A linked project is a Bedrock project tied to an end customer's user profile.

The second is isolation. EFS should be on only for the projects of eligible end customers. Each end customer must sit in their own project, and you attest to each one's eligibility separately. Enabling EFS for the account or the AWS Organization defeats that isolation, so the change should be rejected in favor of per-project EFS.